Eric Liu, a Product Manager at Notion, stated the company's goal in one sentence: "We want to be the place where people and agents meet to do work." Notion is a collaborative AI workspace used by millions of people, and it is building agent orchestration with Claude Managed Agents so that teams can delegate tasks, from coding to client deliverables, directly from their task boards.